# Questions teams ask before bringing their own KMS key to Claude Platform on AWS

**What does CMEK involve here?**
CMEK stands for customer-managed encryption keys. On Claude Platform on AWS, you create an AWS KMS key in your own AWS account and then attach that key to a workspace.

**How do I know this is my procedure?**
Look at the sidebar of the Claude Console. The words **Account managed by AWS** mean that your organization follows the Claude Platform on AWS steps. Without them, the procedure called "Set up CMEK with AWS KMS" is the one to follow.

**Can any member of the organization do it?**
No. The person needs the **Admin** role in the Claude Console. That person also needs `kms:CreateKey` and `kms:PutKeyPolicy` in the AWS account that hosts the organization, so that they can create the key and set its policy. CMEK itself has to be turned on for the organization first.

**Does Anthropic have to approve anything?**
Yes. Anthropic must have approved the organization for Access Transparency, and the Compliance API must be on. If either is missing, Anthropic can refuse to attach the key.

**Can I put the key on the Default Workspace?**
No. The Default Workspace is excluded. The procedure also calls for a workspace that has no key attached yet.

**Should I reuse a workspace that has been running for a while?**
An older workspace without a key qualifies, but a new one is the better choice. Data that already exists stays under Anthropic's key.